NodeLocal DNSCache with kube-dns is the default DNS setup of a new GKE Standard cluster, and it calls for an extra top-level setting in the values file of the `cma-sandboxes` Helm chart for Claude Managed Agents (beta):

```yaml
gke: {dns: nodeLocalCache, kubeDnsUpstreamIP: <address>}
```

Print the address with this command:

```bash
kubectl -n kube-system get svc kube-dns-upstream -o jsonpath='{.spec.clusterIP}'
```

Leaving the setting out doesn't stop the install. The problem appears later, when sandboxes can't resolve hostnames.